A saving of 1-2 days of routine work per model is what one engineer attributed to Claude Code, Anthropic's coding product. The saving came, he said, from asking Claude to turn notebook EDA code into a Metaflow pipeline, after he had written that code to pull data, train a model and evaluate it with basic metrics. The claim belongs to Staff Software Engineer Anton Biryukov, whose testimonial appears on the Claude Code product page.